During an outage, support lead Monique is working with Claude in a Slack thread and wants quicker replies for the next half hour. She does not want to leave the thread or lose the discussion so far.

Claude Tag in Slack has a switch for this. The Claude Code 2.1.290 release of October 5, 2026 added fast mode there. Mentioning Claude with `!fast` switches the thread to fast mode and moves it to Opus if needed. Mentioning Claude with `!fast off` switches back.

```
@Claude !fast
@Claude !fast off
```

Monique sends the first message in the outage thread. While fast mode is on, replies show (fast), so she and her teammates can see the current state at a glance. She keeps in mind that the thread may have moved to Opus, and she sends the second message once the rush is over.